Priya, a freelance event planner, switched on every service she had linked to Claude: her calendar, her documents and her issue tracker. She wondered what each link actually gave Claude, and whether leaving all of them on cost anything.

Each of those links is a Claude connector, which ties Claude to an outside app or service. What a connector hands Claude is a set of tools: the actions Claude can take in that service. Searching her calendar is one example of a tool.

There is a cost to having many on. Tools occupy room in the chat, and they can take up more of it as the number of active connectors grows. To keep one out of a conversation, Priya can select **+** in the message box and turn off its toggle. Outside a project, that also keeps it off in her new chats until she turns it back on.